**Q: I'm about to run the setup interview for the Legal Builder Hub plugin. Someone mentioned a question about "freshness." What is it, and when does it come up?**

The cold-start-interview skill in the Legal Builder Hub plugin, part of the anthropics/claude-for-legal GitHub repository, tells Claude to ask it after the allowlist and deployment-context questions and before the five practice-profile questions. Community skills sometimes bundle reference material such as regulations, statutes or procedural templates. The freshness question asks how long that material should be trusted before you get a reminder to verify it is still current. The scripted prompt mentions 6 months as a common default for regulatory content and 12 months for procedural or stylistic content, and suggests a tighter window for fast-moving areas.